Pre-meeting nerves, a bedtime wind-down, and a search for a Yoga Nidra session are the situations one Claude marketplace entry uses to show what it offers. A person describes the need, and Claude is said to respond with suitable tracks, teachers, or talks. This promise comes from the listing for Insight Timer, a meditation and sleep service.